**What a meeting looks like when the Zoom plugin's example gets no options**

A Scheduled meeting (`type` 2) with `duration` 60 in the 'UTC' timezone is what the Zoom plugin's example requests from Zoom when the caller leaves those values out. Four settings start switched on: `host_video`, `participant_video`, `mute_upon_entry` and `waiting_room`. One starts off: `join_before_host: false`. Passing values in `meetingInfo.settings` replaces these defaults, for instance:

```javascript
settings: { waiting_room: false }
```

The function applying these defaults is `createMeetingForUser(userId, meetingInfo, accessToken)`, from the user-and-meeting use case of the Zoom plugin in Anthropic's knowledge-work-plugins repository.